**Q: So I've got a Claude Managed Agents session going, and halfway through I realized it needs an extra file and probably a different GitHub repo too. Can I swap those in without starting over?**

The file, yes; the repository, no. A session's `resources[]` list can attach three kinds of resource: `memory_store`, `file` and `github_repository`. File resources can be added or removed on a running session.

Memory stores and repositories attach only when the session is created. You can rotate a repository's token later, but mounting a different repo means starting a new session.